Vendor notices at a textile mill land in a shared mailbox that someone opens on Friday afternoons. The engineer who runs the mill's loom-defect summarizer on Claude wonders whether that habit is good enough once the company enrolls in Anthropic's extra protections.

It isn't, if the company commits to the program requirements of Enterprise Frontier Safeguards (EFS), which is in beta on Claude Platform. Before the terms are accepted, the Verification Portal (portal.anthropic.com) can ask the company to confirm two deadlines for Anthropic's alerts. The first is a response within 48 hours. The second is a report back within 7 days.

An alert arriving on Monday morning would be past the 48-hour mark well before Friday, so the mill needs someone checking more often and someone owning the report. For questions about what the requirement covers, the engineer asks the Anthropic account team or Anthropic support before accepting.